Discriminating-case trimming is the last of four levers, listed in order of cost, for an eval whose noise floor is too large for the decision at hand. Iteration on the Claude API prompt or configuration runs against only the discriminating cases, those that separate the variants being compared. The lever has a second part: a confirming run on the full case set at the end. Ahead of it in the order are more reps, more cases, and a pairwise or continuous metric.